A chat assistant and a coding agent, both on Claude Sonnet 5.5, need different starting points than general work does. The latency-sensitive chat assistant starts at `medium` or `low`. The agent, doing agentic coding or multistep tool use, starts at `medium` for well-specified tasks and switches to `high` when tasks get harder or longer. Work that is neither agentic nor latency-sensitive starts at `high`, and `xhigh` or `max` is justified only by a quality gain in evals. These are levels of effort, the token-spending control passed as `output_config.effort` in the Messages API.